`top_indices` holds the positions of the best-matching tools in the Python `search_tools` function of the Claude Cookbook recipe "Tool search with embeddings" (November 24, 2025). It comes from sorting the similarity scores with `np.argsort`, keeping the last `top_k` positions and reversing them, which puts the highest score first. Each position then becomes a dictionary pairing the definition from `TOOL_LIBRARY` with its score.

```python
top_indices = np.argsort(similarities)[-top_k:][::-1]
results = []
for idx in top_indices:
    results.append({"tool": TOOL_LIBRARY[idx], "similarity_score": float(similarities[idx])})
return results
```